**Q: The MCP Inspector can't read my key file from a Compose secret on Linux. I thought Compose sorted out ownership for secrets. Should I just make the file world-readable?**

Don't loosen the mode; change the owner. Without Swarm, Compose secrets are plain bind mounts, so they keep the host file's owner and mode. The MCP Inspector image runs as the `node` user, uid `1000`, which means a key file with mode `0600` must be owned by uid `1000` for the container to read it.

On a Linux host where your uid is different, run:

```bash
sudo chown 1000 ~/.config/mcp-inspector/secret-key
```

This key encrypts `secrets.json` on the Inspector's volume. While it is unreadable, the Inspector refuses to read or write that file and doesn't fall back to plaintext.